# Custom instructions in Claude Tag

Claude Tag, which is Claude working in Slack, is configured at three levels called scopes. The **Slack** scope covers every connected workspace and channel, a workspace scope covers the channels of one workspace, and a channel scope covers one channel. Each scope can hold custom instructions: standing guidance, such as team conventions or where to file tickets, that Claude reads in every session there.

Instructions from different scopes are concatenated in a fixed order. The Slack text comes first, the workspace text second and the channel text last. A channel's instructions therefore add to what is set above them and never replace it.

Authorship depends on the scope. An Owner in the Claude organization can write instructions at any of the three levels. A Claude Tag admin can write them for workspace and channel scopes. Channel members and channel managers can write the channel scope only, unless members have been restricted from editing.

Inside a channel, Claude reads three bodies of configured text:

1. The concatenated custom instructions of the channel's scope chain.
2. The instructions of each bundle that applies there. A bundle is a set of access, such as credentials, repositories and plugins, attached to a scope.
3. The `CLAUDE.md` of any repository that Claude clones.

A channel's instructions stay with that channel. Claude doesn't read them in another channel or in a DM.

Custom instructions are read ahead of the conversation and take priority in practice. They remain guidance, however, and aren't an enforced guardrail. An action that must be blocked should be blocked with access controls, not with a sentence in the instructions field.